**I figured Claude Haiku 5.5 would allow more tokens per minute than Claude Opus 5.6. Is that how the API limits work?**

It isn't. Within a usage tier, the standard Claude API token limits are the same numbers for every Opus, Sonnet, and Haiku grouping: Opus 5.6/5.5, Opus 5, Opus 4.x, Sonnet 5.6/5.5, Sonnet 5, Sonnet 4.6, Haiku 5.5, and Haiku 4.5.

| Usage tier | Input tokens/min (ITPM) | Output tokens/min (OTPM) |
| --- | --- | --- |
| Start | 2,000,000 | 400,000 |
| Build | 5,000,000 | 1,000,000 |
| Scale | 10,000,000 | 2,000,000 |

Each grouping gets its own allowance of that size. Requests-per-minute limits do vary among them.